**Code review: a Python loop that follows Managed Agents workflow runs**

This loop uses the Python SDK with Claude Managed Agents (beta). It should wait for the dynamic workflow runs that an agent starts in a session. `call_tool()` is the author's own function.

```python
client.beta.sessions.events.send(
    session.id,
    events=[{"type": "user.message", "content": [{"type": "text", "text": task}]}],
)
open_runs: set[str] = set()
with client.beta.sessions.events.stream(session.id) as stream:
    for event in stream:
        match event.type:
            case "workflow_run.created":
                open_runs.add(event.workflow_run_id)
            case "workflow_run.status_ended" | "workflow_run.error":
                open_runs.discard(event.workflow_run_id)
            case "agent.custom_tool_use" if event.evaluated_permission == "allow":
                client.beta.sessions.events.send(
                    session.id,
                    events=[{
                        "type": "user.custom_tool_result",
                        "custom_tool_use_id": event.id,
                        "content": [{"type": "text", "text": call_tool(event.name, event.input)}],
                    }],
                )
            case "session.status_idle":
                break
```

**Order of calls.** Open the stream first, then send the `user.message` inside the `with` block.

**Run tracking.** Remove `workflow_run.error` from the discard case. A run lasts from `workflow_run.created` to `workflow_run.status_ended`, and an error event does not end it.

**Custom tool answer.** Answering an `allow` call on arrival is right, but the server can refuse the answer with a 400, for example after it archived the call's thread. Catch `anthropic.BadRequestError`, log it and continue.

**Exit condition.** Breaking on every idle is too early, and termination is unhandled. Use this:

```python
case "session.status_idle":
    if not open_runs and event.stop_reason.type == "end_turn":
        break
case "session.status_terminated":
    break
```

With that change the loop waits through every other idle, so write your own handling for `budget_reached` and `retries_exhausted`.

**Missing confirmation branch.** Calls under `always_ask`, or under `auto` with no determination, pause until the client answers and would wait indefinitely here. Add a branch for `agent.tool_use`, `agent.mcp_tool_use` and `agent.custom_tool_use` events whose `evaluated_permission` is `ask`. Deny when nobody is attending. A blanket allow will not pass review, because it makes `always_ask` behave as always allow.